**Architecture decision record: choosing a platform for an Agent Skills workload**

**Context.** Our reporting service will give Claude its house procedures through Agent Skills, which are packages of instructions, metadata, and optional resources. A deployment script also downloads the content of a stored skill version. We compared the platforms that support the feature.

**Findings.**

| Platform | Agent Skills status | Conditions |
| --- | --- | --- |
| Claude API | Stable | |
| Claude Platform on AWS | Stable | |
| Claude Models on Google Cloud (Anthropic managed) | Stable | |
| Microsoft Foundry | Stable | Hosted on Anthropic deployments only; skill version download endpoint unsupported |

The endpoint missing on Foundry is `GET /v1/skills/{skill_id}/versions/{version}/content`, the one our script calls.

Model choice is open. Among Opus models, Skills work with `claude-opus-5-6`, `claude-opus-5-5`, `claude-opus-5`, `claude-opus-4-8`, `claude-opus-4-7`, `claude-opus-4-6`, and `claude-opus-4-5-20251101`. The Sonnet options are `claude-sonnet-5-6`, `claude-sonnet-5-5`, `claude-sonnet-5`, and `claude-sonnet-4-6`. For Haiku, there are `claude-haiku-5-5` and `claude-haiku-4-5-20251001`.

Retention is a property to record separately from status. The feature is stable, yet it is not eligible for zero data retention (ZDR), and Skill data is kept according to standard policy.

**Decision.** We will build on the Claude API with `claude-sonnet-5-6`.

**Consequences.** A later move to Microsoft Foundry would require a deployment hosted on Anthropic, and the download step would have to be removed or redesigned because that endpoint is unavailable there. Our internal service description will state that Skill data follows standard retention and is outside ZDR.